Tomás maintains an internal admin panel with a "Stop" button beside each memory-cleanup job. His first version of the handler puts the memory store's identifier in the URL, because that is the value the panel displays most prominently. He isn't sure it is the right one.

It isn't. The Cancel a Dream endpoint of the Claude API's Dreams API (research preview) identifies the job by the dream itself. A dream is the asynchronous job that reorganizes a memory store, and the endpoint takes a single path parameter, `dream_id`. It is a string holding the ID of the dream to cancel, in the form `drm_...`:

```
POST /v1/dreams/{dream_id}/cancel
```

Tomás should wire the button to the job's own `drm_` ID rather than to the `memory_store_id` that appears among the dream's inputs.